Claude Models on Google Cloud (Google managed) uses user profiles created elsewhere: in an organization on the Claude API or, as an alternative, on Claude Platform on AWS. Linking comes first. Every Google Cloud project that sends user profile IDs to the platform must be linked to the organization that creates the profiles. Once the links are made, tell your Anthropic account team which projects you linked.